**Reciprocal Rank Fusion for merging search results**

Reciprocal Rank Fusion (RRF) is the technique that Claude Academy's "Claude with Amazon Bedrock" course uses to merge results in a hybrid retrieval-augmented generation (RAG) pipeline. It is needed because vector search (semantic, based on embeddings) and BM25 search (lexical, based on keywords) each have their own scoring mechanism. The scores from the two systems therefore can't simply be combined directly. RRF works from the rank that each system gives a text chunk.